Live commentary in a chess club's widget occasionally trails off, and the spinner never clears. The widget's server streams from the Claude API's `/v1/chat/completions` endpoint and treats `[DONE]` as the only sign that a reply is over.

Each club pays for its own usage through linked billing in Claude Platform OAuth (beta). If `linked_organization_billing_unavailable` cuts a reply after Claude has started it, usually because the club's credit ran out, the HTTP status remains `200` and `[DONE]` never comes. The last `data:` line holds an OpenAI error object whose `error.code` is `billing_error`; this endpoint doesn't send the longer code name.

The server should parse each `data:` line for an error object and end the stream on finding one. It can then clear the spinner and ask the club to buy credits on its Billing page or check its account.